`/claude-api hillclimb`, `/claude-api cost-optimize`, `/claude-api latency-optimize` and `/claude-api migrate` are the four workflows that `/claude-api build-eval` can point to after it has built an eval for a Claude app. Each matches one reason for wanting the eval:

- `hillclimb`: hill-climbing on the eval.
- `cost-optimize`: cutting spend while quality holds.
- `latency-optimize`: cutting response time while quality holds.
- `migrate`: a move to a newer model that has not been made yet.

No onward pointer is given when one of these four started the eval build, since control goes back to it.